Absence from the list of turned-off or changed features doesn't prove that a Claude Enterprise feature is unaffected once an organization brings its own key, because that list is not exhaustive. Features in beta or research preview might go uncovered by the key and can break in such an organization. For these reasons, go through the list with your team before setting up customer-managed encryption keys (CMEK).